Equity Research is a workflow in the Equities & Derivatives area of the LSEG plugin for Claude. It generates a research snapshot from four inputs: IBES consensus estimates, historical fundamentals, price performance and macro context. According to the plugin's listing in the Claude marketplace, the snapshot combines these inputs into an investment thesis.